**Q: I'm connecting a machine to Claude Science with remote control, and it has no package mirror configured. Our Owner saved one for the organization. Will the machine use it, and does that guarantee nothing comes from public sites?**

It can use it. A machine connected with remote control can use the mirror an Owner saved if it doesn't have a mirror of its own. When you connect, the terminal names the mirror and shows where to save your login.

There is no such guarantee, though. Packages on machines connected with remote control may still come from public sites. One example is a machine whose own mirror isn't reachable when Claude Science starts.